A zoo and aquarium audio guide company wants a nightly report of the storage registered by 18 venues, with the company's own storage at the bottom. The developer's first attempt puts all 18 IDs into one query.

The listing is `GET /v1/organizations/external_storage` in the Claude Platform Admin API, which returns buckets registered for Enterprise Frontier Safeguards (EFS) under the name External Storage. Its `user_profile_ids[]` filter accepts up to 10 IDs, each shaped like `uprof_011CZkZCu8hGbp5mYRQgUmz9`, so 18 is too many for one request.

An empty entry in the filter has its own meaning: it matches storage that the caller holds itself. The report can therefore run as two calls. The first carries 10 venue IDs. The second carries the other 8 plus one empty entry, which brings in the audio guide company's own storage.